`snapshot` is an optional boolean on two Python Agent SDK types: `SystemPromptPreset`, which uses Claude Code's preset system prompt, and `SystemPromptCustom`, which carries your own prompt text. Setting it to `False` rebuilds the system prompt on every request instead of reusing the prompt that the session recorded on its first request. The field requires `claude-agent-sdk` v0.2.153 or later.

```python
from claude_agent_sdk import ClaudeAgentOptions

options = ClaudeAgentOptions(
    system_prompt={
        "type": "preset",
        "preset": "claude_code",
        "snapshot": False,
    },
)
```